**Compaction fired before a background build finished**

Picture a coding agent whose async build tool is still working when its conversation, held on a Claude Messages API message thread (beta header `message-threads-2026-08-12`), gets compacted at the token threshold. The older messages can't be thrown away yet. The agent switches to sending the entire conversation with no `thread` field, earlier messages first and the returned `compaction` block behind them. Leaving the thread does not mean turning compaction off, though. These threadless requests go on including the same compaction edit that the thread was sending, `compact_20260112`.